**Self-check: four true-or-false statements on MCP tunnels in Claude Enterprise**

An MCP tunnel relies on a stack that you deploy on Kubernetes with Helm or on a Linux host with Docker Compose. Its parts include the tunnel client (`tunnel-client`), the proxy to your MCP servers (`mcp-proxy`), and the setup component (`setup`). Decide on each statement before you read the answer.

**1. Setup is a one-time step that can never be repeated.**
False. Another run of setup is a recognized way to repair a tunnel's setup. Each run that uses a setup token needs outbound 443 TCP to `api.anthropic.com`, so that path has to be open at the time.

**2. A typo in the domain that setup stored is permanent.**
False. When the setup component has saved the wrong domain, you can correct the stored value later. The same holds for a wrong ID.

**3. A version number is the only identifier that a release of the tunnel stack has.**
False. Releases come with digests in addition to versions. A team that installs from `us-docker.pkg.dev` or from its own registry mirror should note both when it says which release it runs.

**4. Some security concerns remain after a tunnel is deployed.**
True. The security model draws a line between the things that a tunnel protects and the things that are left over, so a tunnel alone is not complete protection. Network choices matter here. If a TLS-intercepting forward proxy exempts `elm.relay.anthropic.com` and `maple.relay.anthropic.com`, the exemption should cover only the tunnel stack's egress addresses, so that inspection still applies to other machines.